A weather data reseller has a gateway that expects a token plus a pile of custom headers. A developer copies all twenty headers from an existing client into a new Claude Tag credential, and the request is rejected with a `400` that has no error code.

In the Claude Tag API, which is in beta for Claude Enterprise organizations only, a Bundle credential of type `bearer` holds its secret in `headers`, inside the `auth` object. That field takes 1–16 entries. Each header's `name` can be up to 128 bytes, and each header's `value` up to 8,192 bytes.

Twenty entries is over the limit, so the developer has to trim the set to 16 or fewer and check that any long token fits in 8,192 bytes. An empty `headers` also fails, because the minimum is one entry.